**Recording a reference's latent representation before surgery**

To keep a record of how reference cells were embedded before an scVI model is extended with new data, save the output of `get_latent_representation()` first. The model comes from `scvi.model.SCVI.load("reference_model/")`, and its `adata` attribute supplies the reference AnnData:

```python
reference_model = scvi.model.SCVI.load("reference_model/")
adata_ref = reference_model.adata
adata_ref.obsm["X_scVI_before"] = reference_model.get_latent_representation()
```

These lines are how the scvi-tools skill in Anthropic's bio-research plugin begins model surgery with scArches (single-cell architecture surgery), and the stored pre-surgery embedding is named `X_scVI_before`.